**Google Cloud support for the computer use and browser use toolsets**

Google Cloud received `computer_toolset_20260801` (computer use) and `browser_toolset_20260801` (browser use) on August 20, 2026. The supported models were Claude Fable 5, Claude Mythos 5, Claude Opus 5, Claude Sonnet 5, and Claude Opus 4.8, the same five that got both toolsets on the Claude API on August 19. Requests on Google Cloud used the same `tools` entries as requests on the Claude API.